Skills and custom tools are two Claude Managed Agents features taught in Anthropic's "Ship Your First Managed Agent" workshop. A skill is described there as a folder of instructions the agent loads on demand, published as versions; `incident-triage-runbook` and `postmortem-report` are the workshop's two skills. Custom tools are described as the way the agent in the cloud calls functions on the user's laptop over the event stream.